**Q: I've never set effort in my Claude API calls. I assumed every Claude model starts from the same default, so comparisons are fair. True?**

That assumption is mistaken: default effort levels differ between Claude models. Effort controls how many tokens the model spends on thinking, text and tool calls, so two models left on their defaults may be working at different levels, and a model swap can change the level without any other edit to your code.

Set effort explicitly in your requests, choosing a level the model accepts with the `thinking` setting you send. That way you know which level produced each latency and quality result, and you can pick the level from an eval sweep instead of inheriting it.